**Tool calls under server-side fallback and Resumable Messages**

Server-side fallback, used on a Claude API request that also enables Resumable Messages (beta header `resumption-2026-10-08`), covers a refusal that occurs inside a tool call: such a refusal can fall back. As with other fallbacks on these requests, the refusing model's complete blocks stay in `content` and an incomplete block does not. Both conditions matter for this rule, so the request has to use server-side fallback and enable Resumable Messages.